A logistics company has a Go dispatch service and a Java billing service. Both run their own Model Context Protocol (MCP) clients and convert MCP data for the Claude API with the Anthropic SDK's client-side helpers. A developer writing error handling needs to know what each service sees when a server hands back a value the Claude API doesn't support.

The conversion functions fail in that case, and the error's name depends on the language. The general name, used in Python, is `UnsupportedMCPValueError`. In Go it is `UnsupportedValueError`, and it comes back as a returned error instead of being thrown, so the dispatch service checks the error from calls like `mcp.ResourceToBlock(resource)`. Java and C# throw `AnthropicInvalidDataException`, which the billing service catches around calls like `BetaMcp.mcpResourceContents(resource)`.